A DevOps lead named Ibrahim has retired the team's old deployment plugin for Claude Code, but it is still in the company catalog. Developers keep finding it and turning it on, and his chat reminders scroll out of sight within a day.

Ibrahim can block it through managed settings, the policy that every machine in his organization reads. In the managed `enabledPlugins` key, he sets the plugin to `false`, writing it as `plugin-name@marketplace-name`:

```json
{
  "enabledPlugins": {
    "deploy-helper@your-marketplace": false
  }
}
```

This has two effects. The plugin is blocked at every scope, so no user-level or project-level setting can enable it. It is also hidden from the marketplace listing, so developers browsing the catalog no longer come across it. The same key set to `true` would do the opposite and force-enable the plugin for everyone.